Anthropic's AI-native SDLC playbook gives two measures for its CI/CD integration and deployment play, in which Claude Code runs non-interactively in the pipeline. The leading indicator is the share of pipeline failures triaged without paging a human, taken from the CI/CD pipeline logs. The lagging indicator is the set of DevOps Research and Assessment (DORA) measures, which the CI system and deployment tooling already emit.